There are two ways to decide which model retries a request that Claude Opus 5.6 refused under server-side fallback, which is in beta on the platforms that support it. A developer can list models by name, and `claude-opus-5-5` is a valid addition. Alternatively, the choice can follow the refusal category, in which case certain categories map to no model at all. Category-based selection uses this setting:

```text
fallbacks: "default"
```